After a round of interviews, the director of a small nonprofit finds that everyone rated the applicant "good" without agreeing on what that meant. The worked example for the job-post-builder skill in Anthropic's Small Business plugin addresses scoring and discussion in its sample interview guide.

Candidates are scored on a rubric with 1/3/5 anchors, which are descriptions of what earns a 1, a 3 or a 5. The anchors are written specifically for the role, not generically. For the made-up payments product manager hire, a 5 on "Ownership" reads: "proactively identified checkout failure mode no one asked them to track, drove fix, documented for team." The debrief guide then sets the order of the meeting. Interviewers share their scores before discussion begins, and the debrief focuses on divergent scores, the places where interviewers rated the candidate differently.